`thinking: {type: "adaptive"}` replaces the fixed thinking budget on Claude Opus 5.6, Claude Sonnet 5.6, Claude Opus 5.5, Claude Opus 5, Fable 5/5.1/5.2, Opus 4.8 and Opus 4.7. On those models the Claude API returns a 400 for the budget form. Claude Haiku 5.5 rejects `budget_tokens` as well, whereas Claude Haiku 4.5 accepts it on every API version.

Rejected:

```json
{"thinking": {"type": "enabled", "budget_tokens": 4096}}
```

Replacement:

```json
{"thinking": {"type": "adaptive"}}
```